**Q: After the Claude Code Base Action finishes, what does it hand back to my GitHub Actions workflow?**

The Claude Code Base Action (`anthropics/claude-code-base-action@beta`) has four outputs. `conclusion` is the execution status of Claude Code, either 'success' or 'failure'. `execution_file` is the path to the JSON file containing the Claude Code execution log. `structured_output` is a JSON string of structured output fields, produced when `--json-schema` is provided in the `claude_args` input. `session_id` is the Claude Code session ID. To learn whether the run worked, check `conclusion`. To read the log of the run, open the file at the path given in `execution_file`.